A stacked area chart of revenue by product or segment and a stacked bar chart of revenue by geography are the two charts marked as must-haves on the financial pages of an equity research initiation report, according to Anthropic's outline for such reports. Both sit on pages 21-24, the Financials part, which is itself marked critical. The outline is `report-template.md`, used by the initiating-coverage skill in the anthropics/financial-services GitHub repository.